**A vocabulary for teaching colleagues to work with AI**

Hannah leads staff training at a regional library system. Her director has asked for a workshop on working well with AI, and so far she has only a loose pile of tips with nothing to organize them.

The Claude Academy course Claude 101 gives her a structure called AI Fluency. AI Fluency encompasses four competencies: Delegation, Description, Discernment, and Diligence. Hannah can use those four names as the headings of her workshop and sort her tips beneath them. Claude 101 teaches AI Fluency as part of getting better results from Claude, Anthropic's AI assistant, alongside iterating on first responses and supplying more specific context. For material beyond that course, "Collaborating with AI" offers free courses on effective AI collaboration, and "AI Capabilities and Limitations" is a free introductory course on what AI can and can't do.